**Evaluating text and images together when moderating**

On some platforms, user-generated content mixes words and pictures, and the two must be judged together for moderation to be comprehensive. Such an environment calls for a moderator that can interpret more than one media type. This is what multimodal support means, and Claude provides it: the model analyzes images as well as text, so content containing both can be assessed in combination.